**Q: We got Enterprise Frontier Safeguards and noticed the Compliance API is now on. Where's the toggle to disable it? And our Console org sits under a parent org, so did the parent and sibling orgs get it too?**

There's no toggle you can use. In a Claude Console organization that has Enterprise Frontier Safeguards (EFS, a beta feature), you can't turn the Compliance API off yourself.

The parent relationship doesn't carry it anywhere. When a Claude Console organization has a parent organization, the Compliance API spreads neither up to that parent nor across to the other organizations under it. Verification Portal links are a different matter: accepting the EFS terms turns the Compliance API on for other eligible organizations linked to your portal profile.